**Q: How big is the toolset in the Bitly plugin for Claude? I heard it was billed as the most complete of its kind.**

The Bitly plugin's listing in the Claude marketplace does make that claim. It advertises 27 tools, which it describes as spanning link creation, analytics, organizational management and more. On that basis, the listing calls the plugin "the most complete link management solution available in any AI assistant." The superlative is the listing's own description of the product, so it should be read and quoted as a claim made on that page. The figure of 27 tools comes from the same marketplace description.